**Briefing: the `claude-code` feature's README and how it is maintained**

*Subject.* The file `src/claude-code/README.md` in the GitHub repository anthropics/devcontainer-features documents the Claude Code CLI Dev Container Feature. The feature, identified as `claude-code` and kept in the `src/claude-code` directory, performs a global installation of the Claude Code CLI inside a dev container.

*How the file is produced.* A note at the bottom of the README says that it was auto-generated from `devcontainer-feature.json`, the file found at `src/claude-code/devcontainer-feature.json` on the repository's main branch. The same note directs anyone with additional notes to put them in a `NOTES.md` file. A contributor who wants to add an explanation about the feature should write it there.

*What it says about configuration.* The README's options table is empty: its header row is present, and no option follows. Accordingly, each usage example assigns the feature an empty object, as in `"ghcr.io/anthropics/devcontainer-features/claude-code:1": {}`.

*What it says about prerequisites.* Node.js and npm must be available in the container for the feature to work. The README offers three ways to satisfy this:

1. Start from a base container image that includes Node.js.
2. Add the Node.js feature to `devcontainer.json`.
3. Allow the `claude-code` feature to attempt an automatic Node.js installation, which the README describes as best-effort.